**If Anthropic operates the cloud environment for Claude Managed Agents, am I stuck with whatever network access and software it ships with?**

No. Two choices stay with you in a cloud environment: the network rules, which you set on the environment, and any extra packages to install beyond the common languages, databases, and utilities already there. Everything operational falls to Anthropic. It manages the lifecycle of the sandbox (the isolated container where the agent runs commands and edits files), handles the mounting of files and GitHub repositories, and mounts memory stores at `/mnt/memory/`. You have nothing to host or operate. Claude Managed Agents is a beta feature.